An organization's collector can receive a record every time a skill or plugin security scan finishes in Claude Desktop on 3P (third-party mode). Four items are in it: the name, a scan id, the verdict and a summary from the model, which may include quotations from the scanned files. Delivery requires that `otlpEndpoint` has a value and that `otlpDesktopLogLevel` is anything other than `off`. The scans themselves come from turning on `skillScanningEnabled`, supported since version 3.1623.0.